Threshold compaction, the Claude Platform beta feature that automatically summarizes older context at a token threshold, is ideal for two kinds of workload. One is chat-based, multi-turn conversation where users should be able to stay in a single chat for a long period. The other is task-oriented prompts that need a lot of follow-up work, often tool use, and that might exceed the context window.